The ip-legal takedown skill, part of Anthropic's claude-for-legal repository, describes how far the perjury statement in a DMCA takedown notice reaches. In the skill's account, the sworn statement applies to two things: the accuracy of the identification and the sender's authority to act for the rights holder. It does not apply to the fair-use determination itself. The skill adds a warning, however, that liability under 17 U.S.C. §512(f), which concerns knowing material misrepresentations, reaches both.